Dana heads IT at a logistics firm on a Claude Enterprise account. Her finance director has asked a blunt question: the operations team uses Claude every day, so what is the team producing with it, and what does that work cost?

Smart reports are the Claude Enterprise feature built for this question. Anthropic's Claude changelog announced that they became generally available for Claude Enterprise, and it lists them for IT and admins. A smart report shows what a team gets done with Claude and what it costs. It sorts the team's work into workstreams and gives the spend, the deliverables and the points of friction. Because reports are off by default, Dana's organization has to turn them on before she runs one for the operations team.